**Q: I'm reviewing output from a Claude for Manufacturing skill, and a headline has a number that isn't in the table of computed figures at the top. I assume that counts as a fault?**

It does. Anthropic's Claude for Manufacturing plugin calls that table the figures block, a code-produced list with one row per reported figure. Under the rule in `shared/computed-figures.md`, the prose quotes the block: any number that appears in the narrative, a table or a headline must also appear in the block with the same value. The file states that "A number in the prose with no row in the block is a defect." Headlines are named explicitly, so your case is covered, and a number whose value differs from its row breaks the rule too.